The `compliance-tracking` skill in Anthropic's Operations plugin (GitHub repository anthropics/knowledge-work-plugins) carries a description that says when to use it. Six trigger phrases are listed: "compliance", "audit prep", "SOC 2", "ISO 27001", "GDPR" and "regulatory requirement". The description does not stop at those phrases, since it also covers cases where the user needs help tracking, preparing for or documenting compliance activities.

```
name: compliance-tracking
description: Track compliance requirements and audit readiness. Trigger with "compliance", "audit prep", "SOC 2", "ISO 27001", "GDPR", "regulatory requirement", or when the user needs help tracking, preparing for, or documenting compliance activities.
```